**What Gate 3 of rfq-to-quote shows for each line**

Gate 3, the estimator's review stop in the Claude for Manufacturing `rfq-to-quote` skill, presents a set of items for every quote line. They include the path that ran and the model's document reference (or that features were hand-entered, or that no model was built and why), and the drawing revision every feature was read from. Tolerances appear as read, each with reading basis and source. Datums appear both stated and inferred, with inferred ones named. Claude also shows the stock and its fit check with any flag, the operation list setup by setup with its assumptions, the integrity result, and `questions_for_estimator`.